Whether a record will still be retrievable through the Compliance API next month or next year depends on which kind of data it is. Content hard-deleted through the API is gone for good. Five other kinds each follow their own rule: Claude Tag session transcripts, the remaining remote (cloud) session transcripts, local session transcripts from users' machines, chat, file and project content, and Activity Feed records. Together these make up the six retention horizons to consider when planning content retention.